**The `.claude/plugin-name.local.md` file**

`.claude/plugin-name.local.md` is the file in which a Claude Code plugin can store user-configurable settings and state, according to the `plugin-settings` skill in Anthropic's plugin-dev toolkit. It sits under the project root, so its purpose is per-project configuration and state. The plugin's hooks, commands and agents read it. For a plugin called my-plugin, the skill's examples use the path `.claude/my-plugin.local.md`.